**How much power does an `execute` override really have over a browser call? Observe only?**

More than observing. On a driver for the beta browser toolset in Anthropic's Python and TypeScript SDKs, the override can affect a call in three ways. Before calling the parent's `execute`, it can change the input, and the SDK won't re-check what you changed. After the parent's `execute` returns, it can change the result. It can also refuse the call with `ToolError`, which you raise in Python and throw in TypeScript.

The override has a side effect too: the SDK treats every member (browser action) as implemented, so Claude is offered all members that are on by default. Disable the ones you can't serve through `configs`.